`TOUCH_WORDS` lists the commands that Claude Code's privacy mod regards as only touching files: git, `gh`, `cat`, `sed`, `mv`, `chmod`, linters, formatters, test runners and `Get-Content`. When every command on a line starts with one, as a bare word (not `./cat`), after plain `VAR=value` assignments and one `python -m`, `uv run`, `npx` or `bunx`, the mod reads none of the scripts it names for the user's email address. The exemption is lost if the line holds constructs such as a backtick, `$(` other than `$(cat <<`, `<(`, `>(`, `@(` or `<<<`.